A developer at a museum is building a visitor Q&A kiosk and wonders whether a commercial model will need heavy shaping before its answers are presentable, or whether it can be good from the start.

An engineer at Perplexity reported both things in Anthropic's customer story about the conversational answer engine. Aarash Heydari, an infrastructure engineer there, said the company did adjust the model: "We've customized Claude so that we can align these outputs with our ideal vision of how an answer should be presented." Heydari went on to say the customization was not rescuing weak output: "But even out of the box, the answers from Claude 3 Opus are excellent, and our users are happy with them." That second judgment is Heydari's and is about Claude 3 Opus.